The Claude Messages API runs on a service that was migrated from the Python programming language to Rust. That service handles every Claude Messages API request. Engineers Arvin Aminpour and Bharat Mediratta directed Claude through the large-scale Rust rewrite, and they discuss how they did it in Anthropic's piece "Migrating the Messages API from Python to Rust."